**Q: I installed Anthropic's bio-research plugin and my nf-core run died. Does the plugin have anything for debugging pipelines, and what does it cover?**

Yes. The nextflow-development skill in the bio-research plugin, found in Anthropic's knowledge-work-plugins GitHub repository, includes a troubleshooting reference at `bio-research/skills/nextflow-development/references/troubleshooting.md`. It describes itself as "Quick fixes for common nf-core pipeline issues."

The reference has eight parts: exit codes, HPC/Singularity issues, pipeline failures, RNA-seq specific problems, Sarek specific problems, ATAC-seq specific problems, resource management, and getting help. A failed container pull belongs under pipeline failures, a STAR index failure under RNA-seq, and a low FRiP score under ATAC-seq. For basic setup of Docker, Nextflow and Java, the reference points to the inline instructions in Step 1 of the skill's SKILL.md.